The `src/internal` directory of the Anthropic SDK for TypeScript holds modules that sit outside the package's public API. The SDK is published on npm as `@anthropic-ai/sdk` and developed in the GitHub repository anthropics/anthropic-sdk-typescript. According to the README inside `src/internal`, these modules "will change between releases," so what the directory contains in one version of the SDK is not guaranteed to match the next version.